A construction-estimating agent lists three predefined agents it can call on: framing, electrical, and a roofing specialist that most jobs never use. The developer wants the estimator to keep answering contractors during supplier lookups, yet session creation on Claude Managed Agents fails with a 400, even for a basement job with no roof.

The request enables async tools with `async_tools={"type": "enabled"}`, and the error code in `error.details.error_code` is `async_tools_unsupported`. One cause is a model without support for the feature. The API checks the main agent's model after any overrides are applied, and also the model of every predefined agent it lists, whether or not the session starts that agent. The idle roofing specialist is therefore a suspect, while an advisor's model is not, because it isn't checked.

The same code also appears when async tools aren't offered to the caller or for the session's configuration. Creating the session without `async_tools` is the remedy.